Suppose a developmental biologist finds a public study containing more than one kind of sequencing data and needs only part of it. She worries that everything will be downloaded and the wrong analysis chosen without her input. The nextflow-development skill in Anthropic's Bio-Research plugin (knowledge-work-plugins repository) places a decision point at this moment. Study info for a GEO/SRA dataset is fetched with a command like this one:

```bash
python scripts/sra_geo_fetch.py info GSE110004
```

Once that info is in hand, the skill tells Claude to confirm two things with the user. One is which sample subset to download, if the study has multiple data types. The other is the suggested genome and nf-core pipeline. Only after these confirmations does the workflow continue to Step 1, the environment check. She therefore picks her subset and approves the genome and pipeline before the analysis moves forward.